# Writing `frameDomains` entries for an MCP App in Claude

An MCP App in Claude, served by a remote MCP server, can load a website in an `<iframe>` inside a view, which is one rendered instance of the app's UI. The server declares each embedded origin in `_meta.ui.csp.frameDomains` on the view's `ui://` resource. Claude also has to allow the origin for the connector before the site loads.

## The three accepted forms

Every entry is an `https` origin in one of these forms:

| Form | Example | Matches |
| - | - | - |
| Exact origin | `https://editor.example.com` | That host on the default HTTPS port |
| Origin with a port | `https://editor.example.com:8443` | That host on that port |
| Subdomain wildcard | `https://*.example.com` | Hosts below `example.com`, at any depth |

A wildcard may also carry a port, as in `https://*.example.com:8443`. It never matches the bare host, so `example.com` needs its own `https://example.com` entry. Custom connectors, which users add to Claude by URL, must declare each site with no wildcard.

## Spelling rules

An entry has no path and no trailing slash. An internationalized host name is written in its `xn--` form. When an entry takes any other shape, Claude treats it as undeclared and still applies the rest of the list.

```json
{
  "_meta": {
    "ui": {
      "csp": {
        "frameDomains": ["https://example.com", "https://editor.example.com:8443"]
      }
    }
  }
}
```

## Hosts that no form can rescue

Some hosts are refused however they are written. Examples include Anthropic's own domains, IP addresses, private-network names such as `app.internal`, and wildcards over a suffix that unrelated parties share, such as `https://*.co.uk`.